**Q: Okay, so the Word file is unpacked and my edits are grouped. What does Claude actually do for each group under the resume-generator demo's docx skill?**

Each batch of tracked changes gets two sub-steps in the docx skill of the resume-generator demo, which lives in the anthropics/claude-agent-sdk-demos repository. First, Claude maps text to XML by grepping `word/document.xml`, the file holding the main document contents, to verify how the text is split across `<w:r>` (run) elements. Second, Claude creates and runs a script that finds nodes with `get_node`, implements the changes and then calls `doc.save()`. Patterns for these scripts are in the "Document Library" section of `ooxml.md`, which covers the Python library the skill uses to edit existing Word documents.